**Working somewhere other than Claude Platform?**

If your organization uses a different platform and a customer wants to hold their own bucket and key, look up EFS availability first. EFS is short for Enterprise Frontier Safeguards. The procedure in which you register a customer's bucket, have the customer create it and then link a workspace lists its platform among the prerequisites, and the one that it names is Claude Platform.